A stage lighting controller turns a director's typed cues into function calls, and the dimmer rack accepts only arguments of an exact shape. The tool definitions carry `strict`, and an older module still uses `functions`. The developer is testing Claude through the OpenAI SDK and assumes that the flag still protects the rack.

It does not. Anthropic's OpenAI SDK compatibility layer fully supports `name`, `description` and `parameters` under `tools[n].function`, but it ignores `strict`. The tool use JSON is therefore not guaranteed to follow the supplied schema. Entries in `functions[n]` get the same treatment: those three fields work and `strict` is ignored. OpenAI has deprecated `functions` and recommends `tools` in its place. For strict schema validation, the controller needs structured outputs on the native Claude API. The compatibility layer remains useful for comparing how Claude models interpret the cues.